**Q: Order of adoption for tool-context features in a high-volume Claude agent? List with triggers, please.**

A reasonable starting sequence on Claude Platform:

1. **Prompt caching on tool definitions**, from the start. Cache writes cost 25 percent over base input pricing, which pays back on the second request that hits the cache.
2. **Tool search**, which loads definitions on demand. Add it at 10 or more tools, or when baseline context usage becomes noticeable.
3. **Context editing**, which trims old `tool_result` blocks. Add it once conversations run long enough that early results stop mattering.
4. **Programmatic tool calling**, where Claude writes one script in place of several roundtrips. Consider it if repetitive chains of small calls could run as a single batch.